`password` on a Claude Tag `basic` credential can be up to 8,192 bytes, sixteen times the 512-byte maximum for `username`. `username` also has a lower bound of 1 byte, which rules out an empty string. Both fields go in the credential's `auth` object. When a request to the Claude Tag API is outside these limits, the response is `400` with no error code. The API manages the credentials of a Claude Tag Bundle and is in beta for Claude Enterprise organizations only.